Models that run the prefix check can reject, with a 400 error, a Claude API request that edits the system prompt or `tools` in the middle of a conversation. Such changes should be sent in `messages` instead, where the platform supports that. Timing is no workaround. In an Anthropic test on Claude Opus 5.5 and Claude Fable 5.2, requests that made these edits and sent earlier thinking blocks back were refused even as the first request after a compaction at a token threshold.